**Read the code, predict the result: a Managed Agents session in C#**

Study this call to the beta Claude Managed Agents API in the Anthropic C# SDK, then answer the four questions. `meta` is the object returned by an earlier file upload, and `agent` and `environment` already exist.

```csharp
using Anthropic.Models.Beta.Sessions;

var session = await client.Beta.Sessions.Create(new()
{
    Agent = agent.ID,
    EnvironmentID = environment.ID,
    AsyncTools = new BetaManagedAgentsSessionAsyncToolsEnabledParams(),
    Budget = new() { MaxListCost = new() { Amount = "500", Currency = "USD" } },
    Resources = [new BetaManagedAgentsFileResourceParams { FileID = meta.ID }],
});
Console.WriteLine($"https://platform.claude.com/workspaces/default/agents/sessions/{session.ID}");
```

1. How large is the spending cap?
2. Which line makes the uploaded file available to the session?
3. What does the `AsyncTools` line do?
4. The API key belongs to a workspace other than Default. Is the printed link right?

**Answers**

1. Five dollars. `Amount` is a string that counts cents, so `"500"` in `USD` is $5. A cap of $25.00 would be written `"2500"`. Anyone who answered $500 read the figure as dollars and was off by a factor of one hundred.

2. The `Resources` line. Each mounted file is a `BetaManagedAgentsFileResourceParams` entry, and its `FileID` holds the ID of a file that has already been uploaded. The upload therefore comes first and the session second.

3. It turns on async tools for this session. Passing a new `BetaManagedAgentsSessionAsyncToolsEnabledParams` object with no properties set is all the call needs.

4. No. The address is the session's trace link, and its `default` segment fits only an API key in the Default workspace. For any other key, the workspace ID goes in that position, while the `/agents/sessions/` portion and the session ID stay as written.